Interrupting a session can cost work in progress when async tools are in use in the Claude Managed Agents beta. An agent that is merely waiting for a call may still be reported as `running`, and an interrupt ends that pending work. This matters for mid-session configuration changes, because an interrupt is the prescribed step when a busy session needs different tools or MCP servers. The requirement comes from `sessions.update()`, which changes agent configuration only on a session whose status is `idle`.